At a Claude Enterprise organization, a support lead named Yusuf knows that one agent's cap was bumped automatically. He wants to learn when the bump ends and what the cap falls back to.

In the Claude API's spend limit increase request response, such as the one from Approve Spend Limit Increase Request, a limit's read-only `auto_raise` object holds three fields:

```json
"auto_raise": {
  "expires_at": "2019-12-27T18:11:19.117Z",
  "reverts_to": {"amount": "50000", "type": "amount"},
  "spend_limit_increase_request_id": "spend_limit_increase_request_id"
}
```

Only a Claude Enterprise member's per-user limit can have a raise; otherwise the field is `null`. Anthropic reverts the limit some time after `expires_at`. Yusuf should know that setting a different amount before the revert, through the API or in claude.ai, ends the raise for good: `auto_raise` becomes `null` and the limit is not reverted. Setting the same amount leaves the raise in place.